**Inference hooks plus a strict mismatch**

Inference hooks, when they govern a Claude API request, change what a non-matching strict tool call can lead to. Non-matching means the call to a `strict: true` tool misses its schema or names a client tool the request lacks. The response can then stop with `schema_enforcement_failed` instead of running server tools or MCP tools. Discard a response with that stop reason, and don't run the calls it holds.